**Getting the account picker instead of the browser**

For Claude Desktop to open the operating system's account picker at Microsoft 365 sign-in, a Mac needs device management enrollment, Entra ID registration, **Intune Company Portal**, and a managed **Extensible SSO** profile of type **Redirect** aimed at the Microsoft Enterprise SSO plug-in. A Windows device qualifies by being joined, hybrid joined or registered to Entra ID. On the Entra app registration, the broker redirect URIs must be present and **Allow public client flows** must be **Yes**. Together these enable brokered sign-in for the Claude for Government connector; without the broker, sign-in uses the browser.